Four phrases, "knowledge base sync", "virtual assistant sdk", "zva" and "virtual agent", appear together under one `triggers` key in the Zoom plugin for Claude, which is partner-built and lives in Anthropic's anthropics/knowledge-work-plugins repository. One entry from that list reads:

```yaml
  - "zva"
```

The skill that owns this list is the plugin's reference for Zoom Virtual Agent, named `build-zoom-virtual-agent`, and these four phrases make up its complete set of triggers.